**When personal Claude Code rules don't go in `~/.claude/rules/`**

Personal rules for all your projects usually sit in `~/.claude/rules/`, with one exception that sends them to a `rules/` folder under a different directory. In that setup you can still use the files you already wrote, by creating the new `rules/` folder as a symlink pointing at `~/.claude/rules`. The exception applies whenever you have set `CLAUDE_CONFIG_DIR` for Claude Code, and the folder to use is then `$CLAUDE_CONFIG_DIR/rules/`.